# Worked example: preparing a KEDA-scaled Claude Code environment for lost polls

A team runs a Claude Code self-hosted environment (public beta on Team and Enterprise plans) with two replicas of the orchestrator, the process that polls Anthropic and starts runners as sessions queue. KEDA scales their runners from a Prometheus query filtered on `claude_code_self_hosted_orchestrator_connected == 1`. They trace what happens as polls fail.

**One replica fails a poll.** Its `connected` gauge falls to `0`. The kind of failure makes no difference, and the gauge shows `1` only when the most recent poll succeeded. The filter drops that replica, and the other one still supplies a value.

**Both replicas fail.** The filtered query now returns no data. A Horizontal Pod Autoscaler would hold its replica count in this situation. KEDA's Prometheus scaler behaves differently: with the default `ignoreNullValues: "true"`, it takes the empty result for zero and scales in. The team sets `ignoreNullValues: "false"` on the ScaledObject and adds the optional `fallback` replica floor.

**A cause they can prevent.** When the environment secret expires, Anthropic refuses the orchestrator's polls and the orchestrator exits. The deadline appears as Unix time in `claude_code_self_hosted_orchestrator_environment_secret_expiration_timestamp_seconds`, on Claude Code v2.1.346 or later. A new secret has to be in `--environment-secret-file` before that moment.

**Whether rotation needs a restart.** The two replicas differ:

| Replica | Version | Secret delivery | After rotation |
| :- | :- | :- | :- |
| A | v2.1.347 | File, not a `subPath` mount | No restart; logs `holds a new environment secret` |
| B | v2.1.347 | Kubernetes `subPath` mount | Restart |

An orchestrator older than v2.1.347, or one that reads the secret from a variable, would also need the restart.